**I poked around and found a folder called `configLibrary` with a few JSON files in it. What are they, and are my API keys sitting there in plain text?**

That directory is the local configuration location of Claude Desktop on third-party (3P), and the in-app configuration window (**Developer → Configure Third-Party Inference…**) writes to it. Each saved configuration is its own `<id>.json` file. Beside them, `_meta.json` records which saved configuration is applied.

Encryption of the keys comes with a condition. Where the app can use the device's secure storage, the API keys in these files are encrypted for the OS user account that saved them.